**Glossary: four terms from the late stages of eval hill-climbing**

Eval hill-climbing, the `/claude-api hillclimb` workflow, repeatedly runs a fixed eval on a Claude-powered app, changes the codebase and reruns it. The "artifact" is whatever is being tuned. These terms appear when the loop stalls or ends.

**Breadth pass.** A single round in which minimal coverage for every dimension the artifact does not yet cover is drafted in parallel and applied together. It knowingly sets aside the one-change-per-round rule, for three reasons: the dimensions are independent of each other, the round asks about coverage and not attribution, and no one addition would shift the score by a measurable amount alone.

**Directional.** The label required on the final result when the loop ran without a train/test split. Normally the headline is the test-score delta between the baseline and the winner, and both numbers already exist from the per-round runs. Without a split there is no test score, so the delta over the whole set is reported and marked **directional**.

**Held-back test slice.** The portion of cases set aside under the optional three-way split. It is run when the loop ends, on the baseline and on the winner, and on no other version.

**Mid-run grader drift.** A grading fault that comes to light during the loop even though the eval was proven trustworthy at the start. The two typical forms are a rubric that is subtly wrong for one feature and a canonical answer that has gone stale. The initial check does not exclude either of them.